A meal-kit company closes a packing site, and a Python developer must drop its network, `203.0.113.0/24`, from the addresses that may reach Claude without disturbing the rest.

The Claude Admin API's IP allowlist feature (beta) handles this as a read followed by a replace. In the Python SDK, `retrieve()` returns the ranges and their version, and `update()` takes the complete list to keep:

```python
import anthropic

client = anthropic.Anthropic()

allowlist = client.beta.organization.ip_allowlist.retrieve()
keep = [r for r in allowlist.ip_ranges if r != "203.0.113.0/24"]

client.beta.organization.ip_allowlist.update(
    ip_ranges=keep,
    ip_ranges_version=allowlist.ip_ranges_version,
)
```

Omitting a range is what removes it, so `keep` must contain every range still needed; anything dropped by accident can block users and other systems. The SDK sends the beta header. The write needs an access token in a Claude Console organization, or an Enterprise Admin API key with `write:ip_allowlist` in Claude Enterprise.